The **Sessions** tab of the Claude for Government Account portal lists every browser and every Claude application where the user is currently signed in. Each session has its own row, and selecting **Sign out** on a row signs that session out remotely. The Account portal is the personal area of the web portal, so the list covers the user's own sessions and the action affects no one else.